**Handoff note: picking up a Claude cost-reduction search midway**

You are inheriting an eval-driven search whose goal is to lower what our Claude app costs without losing quality. For each lever, here is how to tell whether work remains. No single signal covers all of them.

**Prompt rounds.** The incumbent is the best variant found so far, and the noise band is the amount the eval moves between runs by itself. A new variant has beaten the incumbent only when its margin exceeds that band. A slightly better number inside the band is a miss. Look at the last two entries in the log: if both are misses, prompt rounds are over. They are also over at the cap of roughly 3-4 rounds for the model in question.

**Effort.** Compare the saving from the latest step down with the saving from the one before. On representative benchmark evals each cut saved less than its predecessor while variance increased, so expect a shrinking return and re-measure it on our eval. The place to stop is inside the noise band.

**Model×effort walk.** A cell is one model at one effort level. List the cells nobody has probed and their projected costs. If none projects below the incumbent's cost, and the extension trigger (the condition for extending the walk) is quiet, nothing is left to run. The walk needs no deadline or probe quota from us, because it terminates by itself and the incumbent model and effort setting is its result.

One reminder that applies after any model or effort decision: confirm that `cache_read_input_tokens` is nonzero in responses before trusting the cost figures.